A charge of 1.25x or 2x the base input token price on Claude API usage corresponds to a prompt cache write, the step that stores a prompt prefix for later reuse. The lower figure applies when the entry is given a 5-minute lifetime, and the doubled price applies when it is given a 1-hour lifetime. For Claude Sonnet 5.6, with base input at $2 per million tokens, writing costs $2.50 for the shorter lifetime and $4 for the longer one.